An explicit `"prop": null` in a request body and a missing property may not mean the same thing to the Claude API. The difference can slip into code written with the Anthropic SDK for C# through an assignment of the form `Prop = cond ? value : null`. Most optional properties ignore the `null`, but those the spec marks nullable, including `Container`, `CacheControl` and `ContextManagement`, send it on the wire. Since the request models are immutable, CLAUDE.md in anthropics/anthropic-sdk-csharp recommends constructing the request once and adding conditional properties with a `with` expression.